`browser_toolset_20260801` is the tool type that declares the browser use tool in a Claude API request, letting Claude drive a browser that the application runs. It takes up exactly one entry in `tools`:

```json
{"type": "browser_toolset_20260801"}
```

The entry carries no `name` field, and the request needs no beta header for it.